An early AI capability released by Epic summarized the medical record and included links to the parts of the record where clinicians could verify the summary. Seth Hain, Epic's SVP of R&D, said in a Q&A with Anthropic that this gave organizations and users a foundation of confidence as they moved toward more agentic capabilities. He offered it as an example of letting organizations evaluate AI before production and monitor it afterward.